A help-desk lead at a university gets a ticket: three researchers say they asked for a connector and never heard back. She would like to see just their requests, and just the undecided ones, without reading through everyone else's.

Her organization is on Claude Enterprise, so she can call List Connector Request Requesters in the beta Connectors API and use two of its filters. The `actor_ids[]` query parameter limits results to particular members, given as user IDs prefixed `user_`, at most 100 of them. The `status[]` parameter limits results to `approved`, `denied` or `pending` requests.

```
GET /v1/organizations/connector_requests/{directory_connector_id}/requesters?actor_ids[]={user_id}&status[]=pending
```

If she wants the researchers' whole history for that connector, she leaves `status[]` out and gets requests of every status. Each call carries `anthropic-beta: ce-connectors-2026-09-16`. The Connectors API excludes organizations with HIPAA readiness enabled.